Search results from Claude's web search tool fall under input tokens for billing. The rule covers two situations. Within a single turn, results count as input while Claude goes on to run further searches. Across a conversation, they count as input again in later turns. On the Claude API these token costs come in addition to the fee of $10 USD per 1,000 searches.